ZDR, short for zero data retention, is available to requests that use fine-grained tool streaming: the feature's eligibility status is "eligible". Fine-grained tool streaming is the Claude API capability that delivers a tool's input as Claude generates it, with no server-side buffering or JSON validation. The eligibility comes with one note, which is that restrictions apply to Covered Models.